Keeping provider keys off developer machines, seeing who used what, enforcing budgets and rate limits, logging each model request, and changing providers centrally are five separate administrative jobs for a team that uses Claude Code. One component handles all five from a single place: an LLM gateway that the organization runs between Claude Code and the provider. The five areas are named credentials, usage tracking, cost controls, audit logging, and provider switching. The last of them avoids changes on developer machines only when the gateway presents one Anthropic-format endpoint for every upstream.